`WKWebView` on iOS and `WebView` on Android are the native WebViews in which Claude renders MCP Apps on mobile. MCP Apps are interactive interfaces that appear within Claude's conversational flow. Their design principles on mobile match those on web, but two conditions call for specific adaptations: the constrained viewport and touch-based interaction.